A version requirement that an administrator deployed through Claude Code managed settings has no effect if its value is invalid, because Claude Code discards the value and enforces nothing in its place. This behavior, called failing open, is intentional for the two keys `requiredMinimumVersion` and `requiredMaximumVersion`. To find dropped entries, an administrator can run `claude doctor`, which lists every invalid entry along with its source and field.